Reviewing a pull request before launch, Ibrahim spots a setting a teammate added so that prompt edits would show up immediately in resumed conversations. The teammate proposes shipping it, since the team tweaks wording often.

The setting is `snapshot: false` on the object form of `systemPrompt` in the TypeScript Claude Agent SDK. It turns off system prompt recording, so Claude Code rebuilds the prompt on every request instead of reusing the one recorded on the session's first request.

Recording should stay on in production. With it off, resuming a session with a different `append` or custom prompt has two costs. The next request can't reuse the session's prompt cache. And if the API enforces preserved thinking, Claude loses its thinking from earlier turns. Ibrahim asks for the setting to be limited to development, with mid-session instruction changes sent in a user message or from a hook.